**Q: Our labor rate changed last week. Can't I just type the new one into the chat while Claude for Manufacturing builds the quote?**

No. The `quote-build` skill in the Claude for Manufacturing plugin tells Claude that a rate typed into the current run is not used. Claude is instructed to say that the rate is not on file, to avoid repeating the number, and to offer the `onboarding` skill's "update our labour rate."

That update saves the rate with a name and a date, for every quote after the current one. The skill takes rates only from the `MFG_*` variables or from the plant's stored rates, and when it finds none, it blocks the lines that the rate feeds and produces the rest.